**Throttled calls for replies that would have been short**

A tax-form explainer runs on `claude-opus-4-6` through Amazon Bedrock. After its operator upgrades self-hosted Claude Managed Agents from 0.16.0, Bedrock starts throttling the calls, which ask for up to 128,000 output tokens.

The adjustment is made in the deployment's settings. Under `models.settings`, set `max_tokens: 64000` for the affected model so that requests ask for the smaller output limit.

The conditions are narrow. This applies to `claude-opus-4-6` and `claude-opus-4-7`, reached through a model gateway or Amazon Bedrock, in a deployment upgrading from 0.16.0 or earlier. It is needed only if requests for 128,000 output tokens are refused or throttled there. A deployment that uses both models and sees the problem on both sets `max_tokens: 64000` for each one.